Google Cloud Support, at https://cloud.google.com/support, helps with your Google Cloud account and with access to Claude Models on Google Cloud (Anthropic managed). This offering is the Claude API, operated by Anthropic and reached through your Google Cloud project, and Google Cloud is the party that handles access to it. Billing is also within this team's scope. Topics about Claude itself, including models, API errors, and rate limits, are directed to Anthropic Support.